`tool_runner(compaction_control=...)`, which gave `client.beta.messages.tool_runner()` client-side compaction in 0.x, is unavailable in the `anthropic` Python SDK 1.x. Server-side compaction takes its place, enabled with the beta `compact-2026-01-12` and a `context_management` edit. The switch places a requirement on any loop around the runner that rebuilds `messages` itself: it must append each response's `message.content` in full, and that includes the compaction blocks it contains.